**A teammate says the Claude API endpoint itself is an exfiltration path from our self-hosted sandboxes. How would that even work?**

Your teammate is right. In a self-hosted Claude Managed Agents (beta) sandbox that can reach `api.anthropic.com`, code can call the API with a Developer API key of its own. With that key, it can use features that contact other servers, the MCP connector being one example, and data leaves that way.

The `cma-sandboxes` Helm chart for Kubernetes doesn't stop this. Its controls decide which hosts a sandbox can reach, and they place no limit on what the sandbox sends to those hosts. Prevention takes a proxy outside each sandbox that forwards only that session's API calls, with every other route to the API blocked.